Devin coordinates volunteers at a food bank and cannot read code. His hesitation about having an AI build a shift sign-up app is practical: if something behaves oddly six months later, will he be able to understand it and correct it?

Bubble describes itself as a fully visual app builder with no code required. Everything Claude builds through the Bubble MCP, the beta connection between Claude and Bubble, stays visible and editable in the Bubble editor. There, according to Bubble, users can read the app's logic as plain-language steps, fix what is off themselves and keep changing the app long after the chat ends. If a sign-up rule turns out wrong, Devin would open the editor, read through the steps and change the faulty one, without needing the original conversation.